**"Will my chats be in that file?"**

A novelist at a publishing cooperative is asked by the cooperative's technician to export a troubleshooting file from her Claude app. She wants to know what it holds before she forwards it.

The file is the diagnostic report from Claude Desktop on third-party (3P), made with **Help → Troubleshooting → Generate Diagnostic Report**. It contains the configuration state, application logs, and environment details. Her conversations are not included.

The logs can still carry pieces of her work. A log line can quote text from a file, a message, or a tool's output, and it can name items such as files, folders, chats, and tasks. The app masks details that match known patterns, such as email addresses and common access token formats. A quoted passage or a folder name that matches no such pattern isn't covered by that masking, so she should review the files in the `.zip` before sending it.